A freelance developer hired by a bicycle shop is listing every function he must write so the shop's data can feed the merchant agent in Anthropic's repository anthropics/commerce-agents. He wants to know which ones he can skip in the first release.

The list comes from `MerchantBackend`, the interface in `backend.py` of the `merchant_agent` package. It has 8 reads and 5 `stage_*` methods, plus three methods for staged changes: `get_pending_changes`, `apply_change` and `discard_change`. The staging methods match the repository's rule that every merchant write is staged until a person approves it.

Three further methods are optional, and these are the ones he can leave out: `execute_analysis_query`, `get_analysis_schema` and `get_merchant_context`.